No connection stays open while an application waits on a slow custom tool, and the Messages API learns a call's state only from the conversation. The request that finally carries the outcome therefore repeats what came before, including the earlier `status: "running"` answer and the `wait` call, and lists unchanged `tools`. In a test-run example using `"model": "claude-opus-5-6"` and `"max_tokens": 16000`, that makes five entries alternating `user` and `assistant`, with the final result in the last one. This full history is the `messages` array of an async tools request, on Claude Opus 4.8 and newer models.